Wind-farm technicians spend a morning in one chat with a maintenance-planning agent, asking about gearboxes, blade inspections and spare parts. The developer's workaround is a checkbox on each message that requests a deeper answer, and technicians forget to tick it about half the time.

What they want is a setting that lasts for the conversation. Claude Platform documents this pattern as an orchestration mode, a switch whose scope is the session. In the Python example, which runs `claude-opus-5-6`, an active mode directs the model to give maximum thoroughness to each substantive request. It scouts the task itself first, and then by default it hands pieces to subagents, helper conversations that run in parallel. Switching the mode off returns the orchestration tool to per-request opt-in.

The switch is delivered by mid-conversation system messages, so the model and platform must support them. Fan-out also multiplies token usage.